**Who sends a quote, and whether a revision needs approval again**

Approval of a first quote does not carry over to a revised one in Anthropic's Claude for Manufacturing plugin: each new version waits for the estimator's release just as the original did. Claude's part is to draft the quote and present the cost basis behind it, and a person does the sending. That release point is gate four, at step 11 of the plugin's quoting sequence called Chain 1, and it is defined in the approval gates of the `quote-build` skill.